**Passwords and API keys in exported Claude Desktop data**

A password or API key written in a session, project file, design, slide deck, memory, scheduled task, skill, plugin, or local MCP server argument travels unchanged when a Claude Desktop on third-party (3P) user exports data. No encryption protects the result. For that reason, users should keep the file to themselves, remove all copies once it has served its purpose, and import no exports but their own. The file in question is the export zip, which `exportEnabled` under `claudeAiImport` allows when `enabled` is also on.